Starting a local Code session in Claude Desktop without Git installed became possible on 2026-09-08, provided the session does not use a worktree. Windows users could begin such a session without first installing Git for Windows, also known as Git Bash. The release that dropped this Git requirement was Claude Desktop v1.49585.0.